Workflows, deployments and comparisons are the cases where Anthropic's plugin-dev command-development skill suggests a Claude Code slash command with several positional inputs. That template declares `argument-hint: [source] [target] [options]` and refers to the values in a line such as `Process $1 to $2 with $3...`. File operations and targeted actions get a simpler template with one input, declared as `argument-hint: [target]` and used as `Process $1...`. The skill's `simple-commands.md` labels the one-input version Pattern 3, Single Argument, and the three-input version Pattern 4, Multiple Arguments.